The new secret is live in a moving company's quote assistant, and the developer believes every server has it. She isn't certain, and she wants a way back if one machine was missed.

Claude Platform's procedure for retiring a replaced legacy workspace key gives her that. On the API keys page of the Claude Console (`platform.claude.com/keys/api-keys`), she first chooses **Disable** for the old key. Next she checks that the assistant's Claude API requests still succeed. Only after that does she choose **Delete**.

The order matters because deleting is permanent, while a disabled key can be turned back on with **Re-enable**. If quotes start failing, she can re-enable the old key, fix the missed server, and disable it again. One limit is worth checking beforehand: a key can't be re-enabled while **Allow creating new API keys** is turned off.